**Q: Our agent UI used to show the notes the model wrote between tool calls. After upgrading from Claude Sonnet 4.6 to Claude Sonnet 5.6, the longer ones vanished. Did the model stop writing them?**

It still writes them, but they've moved. Claude Sonnet 5, Sonnet 4.6, Sonnet 4.5, Sonnet 4, Haiku 5.5 and Haiku 4.5 put these progress updates in `text` blocks. Claude Sonnet 5.6 delivers any update longer than a sentence or two in a `thinking` block, which has no text by default, so your interface no longer displays it. Interfaces that showed the updates on Claude Sonnet 5.5 using the `between_tools` thinking type lose them too.

Set `display` in the Messages API thinking configuration to `"summarized"`, or to `"updates"` with the `thinking-display-updates-2026-08-18` beta header, and render non-empty `thinking` blocks.